Yusuf's agent already reaches GitHub with a fixed token. The next service on his list requires users to authorise through OAuth, and he assumes he must now write his own storage and renewal logic outside the platform.

Vault credentials in Claude Managed Agents cover both cases. A vault is a per-user container of credentials, and each credential pairs an MCP (Model Context Protocol) server URL with a token. The API accepts a static bearer token, and it also supports a full OAuth flow with refresh for services that require it. Both shapes go through the same `auth=` parameter of `client.beta.vaults.credentials.create` in the Python SDK. His existing static credential, with the GitHub token in `GH_TOKEN`, looks like this:

```python
credential = client.beta.vaults.credentials.create(
    vault_id=vault.id,
    display_name="GitHub Copilot",
    auth={
        "type": "static_bearer",
        "mcp_server_url": "https://api.githubcopilot.com/mcp/",
        "token": GH_TOKEN,
    },
)
```

For the new service, Yusuf supplies the OAuth shape in `auth=` instead.